**New to this plugin. When I open an international expansion project with `expansion-update`, what will I see before I type any changes?**

You'll see a status summary. In the employment-legal plugin of Anthropic's claude-for-legal repository, the `expansion-update` skill has Claude read the country's tracker file and display its current state in this layout:

```
[Country] Expansion — last updated [date]
Open: [N] | In progress: [N] | Done: [N] | Blocked: [N]

Next priorities (open items with earliest due dates or highest-dependency):
  [item] — owner: [owner]
  [item] — owner: [owner]
  [item] — owner: [owner]
```

The first line gives the date of the last update, and the second counts items in each of four states. The priorities are drawn from open items, picked because they have the earliest due dates or the highest dependency, and each one is listed with its owner.